Where does the connecting container find the gateway and its credential? A developer at a golf-course operator asks this while making a tee-time MCP server available to Claude Enterprise. In the reference MCP tunnel on Docker Compose, the tunnel client gets both from `config/tunnel-client.yaml`:

```yaml
relay:
  tunnel_id: ${TUNNEL_ID}
  token_file: /etc/tunnel-client/connect-token
proxy:
  url: http://mcp-proxy:8080
  allow_non_loopback: true
drain_timeout: 60s
servers:
  - name: tee-times
```

`proxy.url` points at the `mcp-proxy` service, and `relay.token_file` is the path of the connect token inside the container. Leave `${TUNNEL_ID}` exactly as written. The real ID belongs in `.env`, and the Compose file passes it to the client's environment. Each name under `servers` also appears under `routes` in `config/mcp-proxy.yaml`. After creating both files, run this from the deployment directory:

```bash
chmod 644 config/*.yaml
```